**We run GitLab CI on some repos and Jenkins on others. From what I gather, the NightVision plugin for Claude can write pipeline configs for both. Have I got that right?**

Yes, both are covered. The NightVision plugin's CI/CD Integration skill generates pipeline configurations for six systems: GitHub Actions, GitLab CI, Azure DevOps, Jenkins, BitBucket and JFrog. NightVision is a DAST (Dynamic Application Security Testing) and API Discovery platform, and this skill is how the plugin sets up its scanning in a pipeline. You can call it with `/ci-cd-integration` or ask in natural language. An example prompt for GitHub is "Add NightVision scanning to my GitHub Actions pipeline".